**On-call runbook: a Claude Managed Agents worker looks finished or stuck**

Applies to a TypeScript worker that reads a session through `client.beta.sessions.events`.

**1. Establish how the stream loop ended.** There are two legitimate exits: a `session.status_terminated` event, or a `session.status_idle` event whose `stop_reason.type` is something other than `requires_action`. If the worker broke out on an idle event with `requires_action`, that is a bug in the worker, which should have kept reading.

**2. If neither exit was logged, reconnect.** The stream may have thrown, or the server may have ended a quiet stream with no error at all. An empty error log therefore proves nothing. In both cases rerun the whole routine: open `stream(session.id)`, read `list(session.id)`, then consume the stream while deduplicating on event ID.

**3. Do not close the ticket on status alone.** A session whose status reads `idle` may still be mid-turn. Find the most recent idle event and judge by its `stop_reason`.

**4. Sort the calls in the history before touching any.**

| What you find | Action |
|---|---|
| The call has a result | Do not start it |
| The worker's own record shows it started the call | Do not start it again |
| Neither | Answer it |

Sessions that use async tools have separate reconnect guidance beyond this table.

**5. If an operator reports that an interrupt vanished, check the budget.** A `user.interrupt` sent while the session is paused at its budget is accepted but ignored. No event for it appears on the stream, so a dashboard waiting for the echo receives nothing.